**Q: We operate part of a power grid, so I assume we automatically qualify for Specialized Access in Claude's Cyber Verification Program. Right?**

Not automatically. Operating critical infrastructure doesn't by itself qualify an organization for Specialized Access in Anthropic's Cyber Verification Program (CVP). That tier is meant for teams whose work requires authorized, high-risk offensive testing of critical systems, such as pen testing and red teaming them. For most critical infrastructure operators, the suitable tier is Defense Access, which covers security operations, incident response, malware analysis, detection engineering, and vulnerability triage and validation. If your team defends the grid and doesn't run offensive tests against it, Defense Access is the one that matches.